**Q: I remember that issues in the Canopy spec have five priority levels and five issue types. Is that right?**

Yes. In the build plan for Canopy, the project management app specified in Anthropic's archived `riv2025-long-horizon-coding-agent-demo` repository, `type` is one of Story, Bug, Task, Epic or Sub-task, and `priority` is one of Highest, High, Medium, Low or Lowest.

Every issue also has a generated `key` such as "CAN-123". Its title goes in `summary`, which is required and limited to 255 characters. The `status` field is a string that references a board column, for example "todo", "in-progress" or "done". Estimation uses `storyPoints`, an optional number that ranges from 0.5 to 100.